**Q: Which system messages reach `claude-opus-5-6` in this agent-loop request?**

- `messages[0]`: user task
- `messages[1]`: assistant, thinking and `tool_use`
- `messages[2]`: user, `tool_result`
- `messages[3]`: system reminder
- `messages[4]`: assistant, thinking and `tool_use`
- `messages[5]`: user, `tool_result` blocks
- `messages[6]`, `messages[7]`: system messages

**All three system messages set `clear_at: "next_user_message"`.**

Only `messages[6]` and `messages[7]`, and they render in that order. These are turn-scoped system messages (Claude Messages API, beta header `mid-conversation-system-clear-at-2026-08-21`), which render only while no user message follows them. `messages[5]` is a later user message even though it holds just tool results, so `messages[3]` is cleared and the model no longer receives its text. It stays in the array, which leaves the conversation before the thinking block in `messages[4]` unchanged.